**Curbing excess tool use in three moves**

A search tool that fires on nearly every request can be reined in by working through the prompt first and the parameters last. Turn "Default to using [tool]" into "Use [tool] when it would enhance your understanding of the problem." Then strip out over-prompting like "If in doubt, use [tool]," since that wording compensated for undertriggering on older models and now produces overtriggering. Only if the behavior persists does a lower `effort` value come in. This sequence is the tuning advice for Claude Opus 4.6, on which tools that older models neglected are likely to be called appropriately.